**`SocketModeHandler(...).start()`**

`SocketModeHandler`, from Bolt for Python, connects the Claude Cookbook's Slack data analyst bot to Slack using the Bolt `app` and the app-level token in `SLACK_APP_TOKEN`. Calling `.start()` begins listening and blocks for as long as the bot runs. The bot, which is built on Claude Managed Agents, can leave the notebook: copy the code into a `.py` file and deploy it anywhere that can hold a long-lived WebSocket connection.

```python
from slack_bolt.adapter.socket_mode import SocketModeHandler

SocketModeHandler(app, os.environ["SLACK_APP_TOKEN"]).start()
```